A controller at a retail chain waits weeks for every new dashboard, and when the one analyst who understands the company's tables is away, nobody can answer a revenue question. He wants to know where a team in this position begins.

Anthropic says its finance and strategy team had similar trouble before Claude Cowork. Dashboard builds took weeks. Alerts surfaced raw metrics with no context, such as "revenue down 3%" instead of "revenue down 3% driven by a dip in APAC enterprise renewals." The knowledge of which data warehouse tables to query and how to interpret them lived in two or three people's heads.

According to Anthropic's guide "How teams at Anthropic use Claude Cowork," the team's first step was connecting Claude Cowork to the data warehouse via MCP and asking ad-hoc questions against live data. Encoding repeated queries as skills came after that.